**Q: Checking my understanding of `anthropic_beta_agent`: if I never set `enabled` in an MCP toolset's `default_config`, the server's tools are on?**

Yes. In the Anthropic Terraform provider, `tools.mcp_toolset.default_config.enabled` is a Boolean that sets whether the MCP server's tools are enabled by default, and it defaults to true if not specified.

Removing the attribute later works differently from never setting it. Taking it out of the configuration keeps the current value, so deleting the `enabled = false` below leaves the value at false instead of restoring true. Editing or moving the list entry, however, can reset it.

```terraform
mcp_toolset = {
  mcp_server_name = "example-server"
  default_config  = { enabled = false }
}
```